**Q: What's actually included in the Chronograph LP plugin? Names, please.**

The Chronograph LP plugin in the Claude marketplace, built for private capital LP (limited partner, or investor) teams, lists four components:

- `chronograph-cashflow-forecast`
- `chronograph-commitment-pacing-planner`
- `chronograph-gp-meeting-prep`
- `chronograph-look-through-exposure-scan`

Each of those four names appears a second time as an agent: a cashflow forecasting agent, a commitment pacing agent, a meeting preparation agent and a look-through exposure agent. The listing has one further entry with a name of its own, `chronograph-lp-analyst`, which is an orchestrator for end-to-end LP portfolio analysis. That makes four components, four agents that share their names, and one orchestrator.